**Q: When exactly should retry logic kick in for a Claude Managed Agents event stream? I want to wrap the loop properly.**

Retry whenever the loop finishes without reaching a terminal break. That happens in two ways: the stream throws, or the server ends a quiet stream with no error, in which case a TypeScript `for await` loop simply runs out.

The terminal breaks are a `session.status_terminated` event and a `session.status_idle` event whose `stop_reason.type` is not `'requires_action'`. Track whether you hit one. If you didn't, run the entire routine again: open the stream with `client.beta.sessions.events.stream(session.id)`, read history with `client.beta.sessions.events.list(session.id)`, then consume the stream while deduping on event ID. Reopening the stream alone would miss whatever was emitted in between, since SSE has no replay.